An agent built on the Claude API with thinking and tools can produce more tokens over one assistant turn than the limit set in any single call. The reason is that the turn lasts until Claude gives its full response, and every user message that holds tool results continues it with another request. The parameter involved, `max_tokens`, governs one request at a time. A developer should not read its value as a ceiling for the entire tool loop.